**Can I treat "has a badge" as "completed the course" in Claude Academy data?**

*I'm counting completions for our Claude Enterprise org by looking for enrollments with a badge. The logic seemed obvious: finish the course, get the badge.*

The badge is an unreliable signal for completion. Some Claude Academy courses have no badge at all, and a badge can be deleted or revoked.

In the enrollment records that the Admin API returns, check that `status.type` is `completed`. A completed status also carries a `completed_at` timestamp:

```json
"status": {
  "type": "completed",
  "completed_at": "2026-10-08T18:04:00Z"
}
```

In the Python SDK, the test on a listed enrollment is `enrollment.status.type == "completed"`. Switch your count to that condition.